The fto-triage and invention-intake skills both belong to the `ip-legal` plugin in Anthropic's claude-for-legal repository. FTO stands for freedom to operate, the question of whether someone else's patent blocks a product, and fto-triage flags the references an attorney should read before launch. The invention-intake skill takes an invention disclosure and runs a first-pass patentability screen covering novelty, obviousness, §101, bar dates, detectability and strategic value.